# Design note: declaring a network block with `gatewayInternalNetworks`

**Context.** Claude Code normally refuses a Claude apps gateway at a public IP address. Organizations whose internal network uses public IPv4 ranges can declare, in the `gatewayInternalNetworks` managed setting, one block that holds both the gateway and users' machines. Declaring a block brings four constraints to `/login`.

**The client must be inside the block.** A machine that reaches the gateway from a VPN address pool, a container or WSL2 NAT segment, or a foreign network gets `Claude Code only signs in to <host> from inside its declared network <block>`. Developers should sign in from the host OS on the company network. When the reported address is also your own public space, swap the gateway's entry for a wider block that spans both, no larger than `/8`.

**Every DNS record must be inside the block.** All records for the gateway name have to fall in that single IPv4 block; a private or IPv6 address outside it still fails with `Every address for gateway host <host> must be inside its declared network <block>`. Publish only in-block records on developer machines, or give the gateway a separate internal-only name.

**The check is direct.** Claude Code verifies a gateway on a declared block without an HTTP proxy. If `HTTPS_PROXY` or `HTTP_PROXY` applies to it, sign-in fails until the developer's machine has the `NO_PROXY` entry that the message names.

**The value must validate.** A message beginning `gatewayInternalNetworks in managed settings` identifies the validation rule that was broken. New gateway sign-ins on that machine are refused until you fix the named entry in the managed settings source you deploy and rerun `/login`.